**Pre-upgrade work for PgBouncer and custom connection strings**

PgBouncer, a database connection pooler, needs attention if it runs in transaction mode in front of self-hosted Claude Managed Agents. That includes Azure's built-in PgBouncer. Change how your servers connect before upgrading to 0.20.0, or sessions can end permanently. Separately, check any database connection strings you wrote yourself, because some forms stop the server from starting.